**Message Batches, Models API, `inference_geo` and the advisor tool**

Message Batches, the Models API and `inference_geo` (data residency) are generally available on the first-party Claude API and on Claude Platform on AWS, which Anthropic operates. The advisor tool, a server-side tool, is in beta on those two platforms. Amazon Bedrock, Google Cloud Vertex AI and Microsoft Foundry support none of the four.